**Created three vaults this morning, ticked `vault.created` in the Console this afternoon. When do the three notifications show up?**

They won't. A Claude Managed Agents webhook event goes only to the endpoints that are subscribed to its type at the moment it is emitted. This morning your endpoint had no subscription to `vault.created`, and adding one later does not backfill. You will receive that type only for vaults created from now on.

The same holds for a disabled endpoint: whatever is emitted while it is off is not replayed when you turn it back on. Choose event types under **Manage -> Webhooks** in the Console before the activity you care about begins, and recover anything you missed by listing or fetching the resources.